Marketers keep rewording the descriptions of rarely used integrations in a sales-CRM copilot on Claude Mythos 5.1, and those deploys land while conversations are open. Most chats are unaffected, but a few lose their earlier reasoning. The integrations are all declared with `defer_loading`.

The explanation lies in preserved thinking, under which Claude Mythos 5.1's replayed `thinking` blocks are checked against the `system` prompt, `tools` and messages that preceded them. A `defer_loading` tool is left out of that comparison only for as long as nothing has named it. Three things end the exemption: a tool result, a tool-search result, or a `tool_addition` naming the tool. From then on it is compared, and a reworded description counts as an edit.

The developer should hold a named tool's definition fixed for the rest of that conversation. The migration script `prefix_diff.py` follows the same rule when diffing captured requests.